**What remains to do once the Owner confirms revocation**

A leftover Secret still sits in each cluster where you created a new one for a Claude Enterprise MCP tunnel's connect token. With the old token revoked by the Owner, that leftover should be deleted, cluster by cluster. To tell it from the Secret the pods now read, use your note from the switch: the name you copied before changing the Helm value `tunnel.connectTokenSecret`.